The owner of a vinyl record shop built her own email sorter on the Claude API. Her prompt says only "describe and categorize this message", so she has no fixed layout to code against.

Anthropic's example ticket routing prompt defines the layout. It requests two outputs from Claude in a set order: a single sentence summarizing the request inside `<summary>` tags, followed by the intent label (the category for the ticket) inside `<intent>` tags. The prompt's final lines restate the rule:

```text
Remember to always include your one-sentence summary before your intent output. The summary should be enclosed in <summary> tags and the intent in <intent> tags. Return only the summary and the intent.
```

For a customer asking where a preordered album is, the requested format looks like this:

```text
<summary>The user asks where their preordered album is.</summary>
<intent>Order Tracking</intent>
```